An operations engineer at a logistics company needs to put a cap on what the organization can spend. Working in Go, she types `client.Beta.Organization.SpendLimits.New`, and the code does not compile. She tries `Update` next, with the same result.

In the Anthropic Go SDK, the beta `SpendLimits` service offers four methods of its own: `Get`, `List`, `Delete` and `Set`. Neither `New` nor `Update` exists there. The method that sets an organization spend limit is `Set`, which takes a context and an `anthropic.BetaOrganizationSpendLimitSetParams` value and sends POST /v1/organizations/spend_limits.

```go
// client: the SDK client; ctx: a context.Context
// params: anthropic.BetaOrganizationSpendLimitSetParams
limit, err := client.Beta.Organization.SpendLimits.Set(ctx, params)
if err != nil {
	return err
}
```

`Set` returns `(*anthropic.BetaSpendLimit, error)`, so `limit` is a pointer to a `BetaSpendLimit`.